Two kinds of tools on one Claude Managed Agents (beta) agent execute in two places. A function you wrote, such as a weather lookup declared as a custom tool, runs in your process. The built-in tools run inside the session sandbox and act on `/workspace`, whereas the Claude Agent SDK ran them in your process with your filesystem as the target. To enable those sandboxed built-in tools, the agent's `tools` include `{"type": "agent_toolset_20260401"}`.